Is an opt-in header still required to upload or download files with the Claude API from C#? It is not, as long as the project uses version 12.41.0 or later of the Anthropic C# SDK. The Claude Files API is no longer in beta, and an application that still sends `files-api-2025-04-14` should be migrated away from it. A plain `AnthropicClient` reaches the feature through `client.Files`.

```csharp
using Anthropic;

AnthropicClient client = new();

using var download = await client.Files.Download("file_011CNha8iCJcU1wXNR6q4V8w");
```